**Oops, I ran `gcloud kms keys create` without the Anthropic label. Do I have to throw the key away and start over?**

Keep it. A Google Cloud KMS key that already exists can be given the organization label that Claude's customer-managed encryption keys (CMEK) feature requires. Use `gcloud kms keys update` with `--update-labels`:

```bash
gcloud kms keys update <your-key-name> \
  --project=<your-project-id> \
  --location=<region> \
  --keyring=<your-keyring-name> \
  --update-labels=anthropic-org-<ORGANIZATION_UUID>=true
```

Write your Anthropic organization ID in lowercase in place of `<ORGANIZATION_UUID>`. Any labels the key already has are left untouched by this command. Run it before you verify the key in Claude, because verification fails while the label `anthropic-org-<ORGANIZATION_UUID>` with the value `true` is missing.